The knockout check is a step in the `clearance` skill of the `ip-legal` IP Counsel plugin, found in Anthropic's anthropics/claude-for-legal repository. It tests a proposed trademark for intrinsic bars, which are problems that kill a mark regardless of prior registrations. Eight bars are covered: generic, descriptive, deceptive, geographic, surname, false connection, prohibited matter and functional. The check runs after intake and before the search for similar marks.